**Q: I opened an MCP proposal PR a while back, before the new release schedule existed. Someone told me I have to close it and file a fresh one. Do I really lose the whole discussion thread?**

You don't, so leave it open. Model Context Protocol (MCP) Specification Enhancement Proposal (SEP) pull requests opened before the six-month release cycle took effect remain valid. They keep their numbers, discussions and completed decisions, and authors do not need to close and recreate them. Your proposal does need two things before its next formal review: sponsorship from a working group or the Core Maintainer group, and an entry in the SEP review queue. If it was already accepted, it stays accepted, but it must be Final and merged by the soft freeze date to be included in the release targeted for March 30, 2027.